A sales enablement dashboard shows a row for each proposal PDF that Claude generates, with the document's name and size beside a download button. The developer has been fetching every PDF in full just to count its bytes.

The Files API on Claude Platform has a metadata call that answers both questions. The proposals come from Agent Skills, folders of instructions and scripts that run through the code execution tool in the Claude Messages API and return a `file_id` for each document. In the Anthropic Python SDK, `client.files.retrieve_metadata` takes that ID and returns an object that includes `filename` and `size_bytes`:

```python
client = anthropic.Anthropic()
file_id = "file_011CNha8iCJcU1wXNR6q4V8w"

file_info = client.files.retrieve_metadata(file_id=file_id)
print(f"Filename: {file_info.filename}, Size: {file_info.size_bytes} bytes")
```

The dashboard fills each row from those two fields. Fetching the content is a separate call, `client.files.download(file_id=file_id)`, which the app can run when a salesperson clicks the button.